**Porting guide: moving file code from hosted Claude Managed Agents to a self-hosted server**

A client that already uploads files to the hosted service needs one addition to work against a self-hosted Claude Managed Agents server: the beta identifier `self-hosted-files-2026-12-09`. The upload itself is performed the same way in both places. The Files API is in preview on self-hosted servers and stays off until the operator provides a file store.

| Destination | File request with the beta | File request without it |
|---|---|---|
| Self-hosted server | Required form | `400` error |
| Hosted service | Refused | Normal form |

The `400` applies to more than uploads. Listing, reading, downloading or using a file all fail the same way when the beta is absent. And because the hosted service refuses the identifier, code that talks to both destinations has to add it only for the self-hosted one.

Each client carries the identifier differently.

**cURL.** It goes in the `anthropic-beta` header:

```text
anthropic-beta: self-hosted-files-2026-12-09
```

**SDK.** Pass it on every call, not once on the client. In Python, with `client` pointed at your server:

```python
betas = ["managed-agents-2026-04-01", "self-hosted-files-2026-12-09"]
files = client.beta.files.list(scope_id=session_id, betas=betas)
```

Session calls in the SDK add the Managed Agents beta for you.

**`ant` CLI.** Use the `--beta` option. Here session commands need the Managed Agents beta spelled out too, so they take both options:

```text
--beta self-hosted-files-2026-12-09 --beta managed-agents-2026-04-01
```